**Q: I've already done a ton of discovery interviews and feel pretty good about the problem. Why bother showing people a prototype too? What would it add?**

Anthropic's guide "The Founder's Playbook: Building an AI-Native Startup" argues that real users reacting to something they can actually touch will tell a founder things that a dozen problem-solution discovery interviews couldn't. The two steps do different jobs. Your earlier interviews established that the problem you're solving is real. The prototype, a lightweight functional sample of your idea built with Claude Code, asks potential users to engage with the proposed solution itself.